The `moderate_text(user_text, guidelines)` Python function in the Claude Cookbook recipe "Building a moderation filter with Claude" (published March 3, 2024) receives its rules as an argument and places them in the prompt. Customizing the filter therefore means editing the descriptions or examples under the "BLOCK" and "ALLOW" categories, a key benefit of the approach. The recipe calls the unchanged function with two guideline strings, one general and one for a rollercoaster forum:

```python
classification = moderate_text(comment, example_guidelines)
classification = moderate_text(title, rollercoaster_guidelines)
```